**I was looking at the Coinbase plugin in the Claude marketplace and assumed it was just one skill that hooks up the connection. Is that the whole thing?**

No, the Coinbase plugin includes two skills, and the connection is handled by one of them. The first skill is named `coinbase`. It finds the right Coinbase product and loads that product's workflows. The second is named `coinbase-mcp`. It connects the hosted Coinbase MCP through native OAuth, verifies access, and uses the tools that the selected client exposes. Both appear under "What's included" on the plugin's Claude marketplace listing, so the plugin pairs a skill for choosing a product with a skill for connecting to Coinbase MCP.